**Claude in Chrome: availability**

Claude in Chrome is Anthropic's Chrome extension for browser use with Claude. It is offered on the paid plans, which are Pro, Max, Ultra, Team, and Enterprise. Subscribers can use it in three places: the Chrome side panel, Claude Cowork, and Claude Code. The side panel runs as a Claude Cowork session, though on Enterprise plans that depends on an owner enabling Claude in Chrome and Cowork in the cloud.